# Version guide: what your scripts can rely on in a Claude Code self-hosted runner

Wrapper scripts (run in place of the Claude Code binary) and the `checkout` lifecycle hook (run in place of the built-in clone) behave differently across Claude Code versions. Self-hosted environments are in public beta on Team and Enterprise plans.

**Adding team instructions from a wrapper.** Consider this final line:

```bash
exec "$CLAUDE_RUNNER_CLAUDE_BIN" "$@" --append-system-prompt "$(cat /opt/team-instructions.md)"
```

| Version | Result | What to do |
| :- | :- | :- |
| v2.1.283 or later | The control plane's prompt is used first, then your text | Use the command |
| v2.1.281, v2.1.282 | Exits with `Cannot use both --append-system-prompt and --append-system-prompt-file` | Update, or use the runner image's `CLAUDE.md` |
| Earlier | Your text replaces the control plane's prompt with no error | Update, or use the runner image's `CLAUDE.md` |

Size matters too. On Linux, one argument may not exceed 32 memory pages, or 128 KB at the usual 4 KB page size. The `getconf ARG_MAX` value, often 2 MB, does not describe that ceiling; it limits all arguments plus the environment together. Text of 128 KB therefore goes in `CLAUDE.md` even on v2.1.283 or later.

**Variables in the `checkout` hook.**

- From v2.1.229, `CLAUDE_RUNNER_CLIENT_PLATFORM` identifies the client surface behind the session, for example `web_claude_ai`, `desktop_app`, or `ios`. It can be unset, so scripts using `set -u` should write `"${CLAUDE_RUNNER_CLIENT_PLATFORM:-}"`.
- From v2.1.280, `GIT_CONFIG_COUNT`, `GIT_CONFIG_KEY_n`, and `GIT_CONFIG_VALUE_n` carry git settings that the runner fixes for the git your hook runs.